A consulting company's records system must keep the slide decks and spreadsheets that Claude built for consultants in claude.ai. The developer collects user attachments from each chat, yet a deck that Claude produced during one conversation never shows up in the archive.

Such output has its own place in the Compliance API, which serves these endpoints only to Claude Enterprise organizations. Each message from Get chat messages (`GET /v1/compliance/apps/chats/{chat_id}/messages`) has a `generated_files` array for files the assistant created during the conversation through tool use, such as PDFs, spreadsheets or slide decks. It typically appears on assistant messages.

```json
"generated_files": [
  {
    "id": "claude_gen_file_01TbR8wAcCeFhJkLnPqStUvX",
    "filename": "requirements_summary.csv",
    "mime_type": "text/csv",
    "size_bytes": 2048,
    "md5": "89968669461d95416549937168269d6b"
  }
]
```

The archiver should read this array in addition to `files`, allow for `null`, and pass each `id` to the content endpoint for generated files.